**Q: I'm new to Zoom's Rivet and want a standup bot that knows who's in each Team Chat channel. I assumed one client and one set of credentials would cover everything. Is that right?**

No. The rivet-sdk skill in the partner-built Zoom plugin (anthropics/knowledge-work-plugins) describes this app as a "Team Chat Standup Bot with Channel Intelligence", and it pairs two Rivet modules: `ChatbotClient` and `TeamChatClient`.

The two halves authenticate differently. The chatbot side uses Client Credentials. The Team Chat APIs, which the bot calls to look up channels and members, use either User OAuth or S2S (server-to-server) authentication. So the choice between User OAuth and S2S applies to the Team Chat calls, while the chatbot stays on Client Credentials.